Two companies share the part of an MCP tunnel that your network dials into on Claude Platform (research preview). Provisioning and control of the tunnel itself are in Anthropic's hands. The edge servers and the network beneath the tunnel are run by Cloudflare. Those Cloudflare servers, which the cloudflared connector contacts from your side, are the tunnel edge, sometimes shortened to "the edge" or written as "the Anthropic-operated tunnel edge".